**The `builtin_m365_call` event**

`builtin_m365_call` is the audit event that Claude Desktop on 3P records for each approved tool call to the local Microsoft 365 connector. The app sends it to the organization's OTLP collector under the `service.name` value `claude-desktop`, and each record identifies the user. Receiving it takes two steps. First, set `otlpDesktopLogLevel` to `info` or `debug`, since the default is `error`. Then, in the collector, keep the log records whose body is `builtin_m365_call`.